Trying out a study-notes agent on his MacBook, a developer follows a Linux habit and runs `mkdir /workspace`. The command fails.

On macOS the root volume is read-only, so `mkdir` can't create `/workspace`. A worker for self-hosted Claude Managed Agents (beta), the process that runs sessions on your host, can use another working directory. Choose one that you can write to, such as a `workspace` directory in your home directory. With the `ant` CLI worker, create it first and pass it with `--workdir`:

```bash
mkdir -p ~/workspace
ant beta:worker poll --workdir ~/workspace
```

If the agent will also use memory stores, which hold an agent's memories and are attached to sessions, there is more setup. Memory stores add their own host requirements, and a macOS host has to be prepared before they can be used.